Two itinerary prompts went out together as a trial from a bicycle-tour company. The developer printed what came back, searched it for the itineraries, and found only counters and empty fields.

Nothing went wrong. Creating a batch with the Message Batches API returns a description of the batch, not the model's output, because the requests are processed asynchronously. For a two-request batch, the relevant fields look like this:

```json
{
  "processing_status": "in_progress",
  "request_counts": {
    "processing": 2,
    "succeeded": 0,
    "errored": 0,
    "canceled": 0,
    "expired": 0
  },
  "ended_at": null,
  "cancel_initiated_at": null,
  "results_url": null
}
```

Both requests are counted under `processing`, and the other four counters are 0. The three `null` values fit a batch that has just been created. The itineraries become retrievable once `processing_status` changes to `ended`, which the developer can detect by polling with the batch's `id`.